A deployment's `schedule` entry is what makes Claude Managed Agents run an agent on a recurring timetable. It holds three keys. `type` names the kind of schedule, `expression` gives the pattern, and `timezone` says which zone the pattern is read in. The Field monitor quickstart, which produces a weekly what-changed brief, sets them like this:

```yaml
schedule:
  type: cron
  expression: "0 9 * * 1"
  timezone: America/Los_Angeles
```

Read together, those values start a run at 9:00 each Monday in the `America/Los_Angeles` zone.